Forty-four bytes at the start of a standard WAV file are left out when its audio goes to a Zoom meeting through a virtual microphone. What follows them is the audio data itself, 16-bit signed PCM samples. The Zoom plugin in anthropics/knowledge-work-plugins, in its guide to sending raw data with the Windows Meeting SDK, marks those leading bytes "skip this" and names them the RIFF header. Its sample code jumps over them with a single seek on the file stream:

```cpp
file.seekg(44, std::ios::beg);
```